**I assumed the Java MCP server quickstart would have me wire up the server by hand with the plain SDK, but I'm seeing Spring everywhere. Am I in the wrong place? I want to build an async server myself.**

The Java quickstart for building a Model Context Protocol (MCP) weather server is a demo built on Spring AI MCP auto-configuration and boot starters, so the Spring code is expected. Its reference material is the Spring AI MCP Server Boot Starter documentation. For a manual implementation, whether a sync or an async MCP server, go to the MCP Java SDK server documentation at https://java.sdk.modelcontextprotocol.io/, which covers creating both kinds of server by hand.